Three items should be ready ahead of any code for a Claude Managed Agents client that uses async tools (beta, header `managed-agents-2026-04-01`). The developer needs an agent environment, an SDK updated to its latest version, and a discoverable credential, of which a CLI sign-in is one example. Because the SDK locates that credential, a Python program starts with `from anthropic import Anthropic` and builds its client with a bare `client = Anthropic()` call.